A studio building a mobile puzzle game has an agent that triages crash reports. Each morning a developer copies the agent's findings by hand into the team's issue tracker, because the agent can't touch it.

In self-hosted Claude Managed Agents, a Model Context Protocol (MCP) server removes that copying. An MCP server gives an agent tools for working in another system, and an issue tracker is a typical example. Two situations call for one: agents should read or update data in a service the team uses, or they need internal tools that are reachable only from the team's network. The tracker is the first kind.

To set it up, the developer adds the tracker's MCP hostname to `mcp.allowed_hostnames` in the settings file, applies the change, and adds the MCP server's URL to the agent with the MCP connector.